**Q: Reading the compose file for Claude's MCP tunnels quickstart, I count three services. I'd heard the tunnel was two containers. Is one of them extra?**

Both counts are right. The tunnel stack for MCP tunnels (research preview on Claude Platform) is two containers, and the quickstart's Docker Compose file adds a third service as something to call:

- `mcp-proxy` is the proxy, one half of the tunnel stack.
- `cloudflared` is the other half of the tunnel stack.
- `hello-mcp` is the sample MCP server that runs alongside the stack.

So the service outside the stack is `hello-mcp`. All three definitions carry the same restart policy:

```yaml
restart: unless-stopped
```

This file is meant for local testing, and production deployments have their own Helm and Docker Compose guides.